Writing style rules in a prompt get close compliance from Claude Fable 5.2, which is why strict ones can backfire. A hard cap like "one instruction per sentence, in 20 words or fewer" can leave the prose choppy. Order matters when fixing this. Begin by deleting the rules you no longer need, and only afterward add "Communicating clearly," the system prompt text Anthropic provides for final reports and handoffs that are easy to follow.